# Annotated code: routing tool calls in a mixed agent loop

An agent that controls a desktop often needs more than a mouse and keyboard. On the Claude API, extra tools go in the same `tools` array as the `computer_toolset_20260801` entry. That applies to the bash tool, the text editor tool and your own custom tool definitions. When part of the work stays inside webpages, the browser use tool can be declared in that request too.

The loop then has to send each `tool_use` block to the right executor. In this Python sketch, `block` is the block as a dictionary, and the helper functions belong to the application:

```python
def route(block):
    if block.get("toolset_name") == "computer":
        return run_computer_member(block["name"], block["input"])
    return run_other_tool(block)


def run_computer_member(name, tool_input):
    if name == "cursor_position":
        x, y = cursor_in_screenshot_pixels()
        return f"X={x}, Y={y}"
    return desktop_action(name, tool_input)
```

**The first check reads `toolset_name`.** The computer and browser toolsets have members with identical names, `screenshot` and `key` among them. The name alone can't tell the loop which one Claude called, but `toolset_name` can.

**Coordinates stay with their toolset.** The two toolsets operate independently, and each has a coordinate frame of its own. A point from a browser call shouldn't be handed to the desktop executor.

**`cursor_position` returns text.** Its input is `{}`, and the expected result is a short string like `X=512, Y=384`, expressed in the pixels of the screenshots you return.

**One block or many.** A single turn can contain several computer actions, so the loop normally calls `route` once per block. If yours can execute just one action for each round trip, set `disable_parallel_tool_use` to `true` inside `tool_choice`. Each turn then contains no more than one member `tool_use` block.